**Q: What should the lead agent be doing while its helpers are busy? Ours, on Claude Fable 5, just sits idle until they report back.**

It should keep working. For an orchestrator (the lead agent that hands out work) built on Claude Fable 5, prefer asynchronous communication with subagents (the helpers) over blocking until each one returns. A matching prompt:

```text
Delegate independent subtasks to subagents and keep working while they run. Intervene if a subagent goes off track or is missing relevant context.
```

This gives Claude Fable 5 three duties. It delegates subtasks that are independent, it continues its own work in the meantime, and it steps in when a subagent drifts or lacks context that it needs.